**Q: How does JetBrains get an AI agent to port an app to a different language or framework?**

It joins two steps, as CTO Vladislav Tankov described in Anthropic's August 13, 2026 interview while discussing long-running agentic-coding experiments. In one step, JetBrains gives an agent running Claude Fable 5 specifications in the form of text and images, and has it implement sophisticated apps that resemble an IDE (integrated development environment). In the other, the agent generates the specifications itself, based on an existing app. Tankov said that combining the two lets JetBrains rewrite an app from one runtime, framework or language to another "in a nearly black-box setup."